**Deploying `sshHostCommands` to a team**

`sshHostCommands` is the settings key that lets Claude Desktop users create a remote machine with your command-line tool. To deploy it, set the key on each computer, in Claude Code's mobile device management (MDM) policy or in the managed settings file. Desktop ignores the key in server-managed settings. Give the program's full path in the entry's `command` field, and deploy one entry to Windows computers and a separate one to macOS and Linux computers.